**Q: If I already have an old job ad or offer letter on file, does the hiring skill in Claude's Small Business plugin use it, or does it start over every time?**

It uses your document. The job-post-builder skill in Anthropic's Small Business plugin (GitHub repository anthropics/knowledge-work-plugins) works in phases, and one rule covers three of them: Phase 3, which writes the job post, Phase 4, which writes the interview guide, and Phase 5, which writes the offer letter. If Phase 2 turned up an existing job post, interview guide or offer letter, the skill instructs Claude to treat that document as the structural template for the matching phase. An offer letter you already use, for example, sets the shape of the new offer letter in Phase 5.